A university lab technician is writing the client side of a research assistant. A colleague has already built an MCP (Model Context Protocol) server holding the lab's protocol documents, and the technician needs to know what her code must send to get data back from it.

The documents are exposed as MCP resources, the feature servers use to make data available to clients. Resources work by request and response. Her client sends a `ReadResourceRequest` that carries a URI, and the MCP server answers with the data.

The URI is what tells the server which resource she wants; it serves as the resource's address. To get the list of documents, for instance, her client puts a URI such as `docs://documents` in the `ReadResourceRequest`, sends it, and reads the server's response.